**Q: I'm about fifteen articles into my thesis reading. Every one made sense when I read it, but now they've blurred together and I couldn't tell you who's answering whom. Is this something Claude can help with?**

Yes, this is the situation that an inline literature map from Claude suits. After many papers, the hard part is holding the shape of the whole debate: which papers build on each other, which are in tension, and what each camp takes for granted. Attach the papers or your notes to a Claude conversation and ask it to map the camps. Claude draws clusters of papers grouped by claim, lines marking disagreements between them, and a panel on what each cluster is missing. Compare the result with your own reading.